Giving a service account a new name with the Anthropic Terraform provider replaces the account. If a federation rule targets it, the new account should exist and the rule should be updated before the old account is archived. The rename runs in four steps: add a lifecycle setting to the account, disable its deletion protection in a separate apply, apply the new name, then apply `deletion_protection = true` again. The lifecycle setting from step one, which produces that ordering, is:

```hcl
lifecycle {
  create_before_destroy = true
}
```